Consultant Yusuf writes one shell helper for three clients who reach Claude in three different ways: directly, through AWS, and through Google Cloud. The helper downloads finished bulk results, and he is deciding which lines can be shared and which need a per-client setting.

The call is Retrieve Message Batch results, which streams the results of a Message Batch as a `.jsonl` file. In the curl examples for the Claude API, Claude Platform on AWS, and Google Cloud (Anthropic managed), the version header is identical:

```bash
-H 'anthropic-version: 2026-10-21'
```

Yusuf writes that line once. The host and credentials are what change. The Claude API example calls `api.anthropic.com` with the API key as a bearer token. The AWS example calls `aws-external-anthropic.$AWS_REGION.api.aws` with SigV4 signing. The Google Cloud example calls `claude.googleapis.com` with a token from `gcloud auth application-default print-access-token`.